Deciding how Claude should keep context from chat to chat is not a permanent commitment, and there is no single correct option. A user can start with one arrangement and switch later. The candidates are letting Claude take its own notes, which is Claude's memory; maintaining a folder of files that Claude can open; or using memory for working style and files for project details.